**I've only looked at our connector's sign-up screens on a big desktop monitor. They'll open in a full tab anyway, won't they?**

You can't count on a full tab. While a person adds your connector and signs up with Claude (a beta feature), the pages that your server shows might load in a small browser window or in the browser on a phone. Check that they work at that size.

Go through each page that can appear in the flow: your login page with its Claude button, the optional Continue with Claude page, your sign-up steps, and the permission screen where the person allows Claude to access their account. On that last screen, confirm that the client's name, the `redirect_uri` host, and the account's email address remain readable.